**Q: We track maintenance in Limble, and our MES has no API at all. Are we locked out of Claude for Manufacturing?**

You aren't. In the Claude for Manufacturing plugin, a maintenance system, an MES, or a different ERP or CAD system is named during setup and then runs on scheduled file exports. The plugin's README argues that a plant unable to provide an API can almost always provide a nightly CSV, because it already produces one for somebody's spreadsheet. That route suits your MES.

Limble has a further option. Where a vendor publishes an MCP server, as Limble does, the `custom-connector` skill adds it when you choose. Until you make that choice, the maintenance system runs on exports.